**I'm designing the per-conversation snapshot for our Claude agent. Which pieces need freezing so earlier thinking blocks stay valid?**

Snapshot three things as last sent: `system`, `tools` and the opening message. Replayed `thinking` blocks pass the Claude API's prefix check only while the content before them is unchanged, and all three come before them.

Moving a file out of the opening message or out of `system` is the exception to this freeze. That move invalidates all the earlier thinking, so it goes together with deleting the earlier `thinking` and `redacted_thinking` blocks, once and between tool rounds, as a recorded strip.

The snapshot also doesn't block safety changes, which are appended, or required deletions of secrets, injected text or personal data, which must be removed from running conversations too.